**Q: People keep telling me to "make a skill" in Claude. What is that, exactly? Some kind of plugin I have to code?**

A skill is written instructions rather than something you have to build from scratch in code. Claude Academy's AI Fluency for Scientists (beta) course defines a skill as a set of written instructions that Claude opens when a job matches it. The instructions say how you want a particular job done, such as turning meeting notes into a list of actions, owners and due dates. When work comes along that fits the skill, Claude opens those instructions. In the course's exercise you describe the job in a sentence or two, ask Claude to write the instructions in markdown, and read and trim them before telling Claude to save the skill.